# Change request: retention for the `research` workspace

**Symptom.** The organization has a legacy zero data retention (Legacy ZDR) arrangement. Claude API calls to Claude Fable 5 from `research` fail with HTTP 400:

```json
{
  "type": "error",
  "error": {
    "type": "invalid_request_error",
    "message": "In order to access this model, your organization or workspace must have data retention enabled."
  }
}
```

Claude Fable 5 is a Covered Model, and this error means the retention configuration doesn't meet its 30-day requirement. For Claude Mythos 5.2, 5.1 and 5 the same problem produces a 404 `not_found_error`.

**Impact.** After the change, 30-day retention covers requests from `research` to every model, including models that aren't Covered Models. Other workspaces stay on Legacy ZDR. The default workspace is left alone, since retention there can extend to requests from people who didn't choose a workspace.

**Standing warning.** Where a Business Associate Agreement (BAA) covers protected health information (PHI) only under ZDR, no PHI may pass through a workspace with 30-day retention. Using PHI with a model that requires that retention means contacting Anthropic support or the account team about a separate HIPAA-ready organization, and sending none until they confirm readiness.

**Procedure.**

1. Open `platform.claude.com/data-controls/retention`, the Data retention page in the Claude Console.
2. Choose `research` from the dropdown menu at the top.
3. Select **Standard data retention**. The label reads **Anthropic managed** in some organizations, such as those approved for Enterprise Frontier Safeguards.
4. Click **Save**, then review and accept the terms in the confirmation dialog. Retention stays off until they are accepted.

**Verification.** Reload the page and check that the option is still selected. Requests to Covered Models from `research` then succeed.